The LLM auditor for eval cases sends each case of a Claude API eval through its own isolated model call with a tight audit prompt, collects a structured verdict, and aggregates the results. For N cases the cost is roughly N cheap-model calls, so the user is asked before it runs. The prompt's field names should be adapted to the eval's schema. One working prompt presents a case like this:

```
PROMPT:
{prompt}

REFERENCE ANSWER:
{gold}

GRADER BEHAVIOUR:
{grader_description}
```